# Code review: a Get Workspace call on Claude Platform on AWS

A teammate whose organization runs on Claude Platform on AWS submitted this draft to look up one Workspace:

```bash
curl https://aws-external-anthropic.$AWS_REGION.api.aws/v1/organizations/workspaces \
    -H "Authorization: Bearer $ANTHROPIC_API_KEY"
```

**Comment 1: the path is missing the ID.** Get Workspace is `GET /v1/organizations/workspaces/{workspace_id}`, and it retrieves a single Workspace in the organization. Its only path parameter is `workspace_id`, a string containing the Workspace's ID. The draft stops at `/workspaces`, so please append `/$WORKSPACE_ID`.

**Comment 2: the authentication belongs to a different platform.** The host is correct for Claude Platform on AWS, but requests there are signed with AWS SigV4. In curl that means `--aws-sigv4 "aws:amz:$AWS_REGION:aws-external-anthropic"` together with `--user` holding the access key ID and secret access key. The AWS form of the call also sends the session token in `x-amz-security-token` and sets `anthropic-workspace-id` from `$ANTHROPIC_AWS_WORKSPACE_ID`.

**Comment 3: watch the two variables.** The path uses `$WORKSPACE_ID`, while the header uses `$ANTHROPIC_AWS_WORKSPACE_ID`. Both need a value before the script runs.

**Comment 4 (non-blocking): the version header.** Get Workspace treats `anthropic-version` as an optional string header, so leaving it out is allowed. Anthropic's examples include it with the value `2026-10-21`, and I suggest matching them.

The revised version:

```bash
curl https://aws-external-anthropic.$AWS_REGION.api.aws/v1/organizations/workspaces/$WORKSPACE_ID \
    -H 'anthropic-version: 2026-10-21' \
    --aws-sigv4 "aws:amz:$AWS_REGION:aws-external-anthropic" \
    --user "$AWS_ACCESS_KEY_ID:$AWS_SECRET_ACCESS_KEY" \
    -H "x-amz-security-token: $AWS_SESSION_TOKEN" \
    -H "anthropic-workspace-id: $ANTHROPIC_AWS_WORKSPACE_ID"
```